The "Prompt evaluation" module is the second one in the Claude Academy course "Claude with Google Cloud's Vertex AI." It covers a typical eval (evaluation) workflow, generating test datasets, running the eval, model based grading and code based grading. The module ends with "Quiz on prompt evaluation," which is listed at 3 minutes and is quiz 2 of the course's 9.